**Passing environment variables to the Claude apps gateway**

When a secret reaches the Claude apps gateway as a container environment variable, or from AWS Secrets Manager through env injection, `gateway.yaml` can name the variable in place of holding the value. The gateway looks it up during boot, and an undefined variable makes the boot fail. The syntax is a dollar sign with the variable's name in braces, written generically as `${VAR}`:

```yaml
store:
  password: ${DB_PASSWORD}
```